While tidying a folder of agent skills, a technical writer notices two kinds of files in the Zoom chat skill. He wants to know which one must stay as the way in and which one is an optional extra.

The Team Chat runbook in the partner-built Zoom plugin (repository anthropics/knowledge-work-plugins) answers this in a note at its top. `SKILL.md` is the standard entrypoint for an agent skill, and it also serves as a navigation convention for larger skill docs. The runbook, `RUNBOOK.md`, has a different status: it is an operational convention that is recommended, and it is not a required skill file. The writer can therefore treat `SKILL.md` as the standard starting point and treat the five-minute preflight checklist for Team Chat failures as a recommended companion to it.